`Anthropic-Version` is the API version header, and in the example `--debug` trace for listing agents with the `ant` CLI it carries the value `2026-10-21`. The command that produces the trace mentions no version at all:

```bash
ant --debug beta:agents list
```

The CLI, which is Anthropic's command-line tool for the Claude API, still sends `Anthropic-Version: 2026-10-21` with the request. It is a separate line from `Anthropic-Beta`, the header added because agents are a beta resource.